On Claude Team and Enterprise plans, a colleague who receives your skill can turn it on and use it, yet has no way to change what is inside. Edits you make reach that person automatically the next time they use the skill. You can revoke their access whenever you like, and leaving the organization ends it without any action from you. This is how shared skills behave: they are view-only for recipients.